Claude Sonnet 5.6, released December 21, 2026 under the model ID `claude-sonnet-5-6`, does not accept every request setting. Three examples of settings that can make the Claude API answer with a 400 error are forced tool use (obliging the model to call a tool), prefill (starting the assistant's turn with text written by the caller), and sampling parameters (controls over how output tokens get chosen). These three illustrate the category and should not be read as a complete list.